**Q: We want one Claude Tag Bundle usable across all our Slack channels. Am I right that attaching it once to the workspace is enough?**

Yes. A Claude Tag Bundle that is attached to a Slack workspace can be used in the workspace and in every channel in it, so you do not need a separate attachment per channel. The call is Attach Bundle in Anthropic's beta Organization API:

```http
POST /v1/organizations/claude_tag/bundles/{bundle_id}/targets
```

The same endpoint handles both kinds of destination: it attaches a Bundle to either a Slack channel or a Slack workspace. Whichever you choose must already be set up, because attaching never sets a channel up.